Yusuf has just sent his first request to put a colleague into a group in his company's Claude organization. Some JSON came back, and he wants to know whether this is what success looks like.

When the Claude API's Add RBAC Group Member endpoint (`POST /v1/organizations/rbac_groups/{rbac_group_id}/members`) adds a User to an RBAC Group, it answers with HTTP 200 and a body of this shape:

```json
{
  "created_at": "2024-10-30T23:58:27.427722Z",
  "email": "user@example.com",
  "rbac_group_id": "rbac_group_012rppKaSVsmTo6NqRDXQXNF",
  "type": "rbac_group_member",
  "user_id": "user_01WxYzAbCdEfGhJkMnPqRsTu"
}
```

This is an `RBACGroupMember` object. Yusuf can compare `rbac_group_id` and `user_id` with what he sent, read `email` to confirm the person, and use `created_at` as the time the User was added. The RBAC Groups API is available to Claude Enterprise organizations only and cannot modify groups with source type `"scim"`.